**Q: I've seen analytics tools reject concentrated books. Will Claude nudge a weight or merge a couple of lines so the save goes through?**

The /pre-meeting skill of Claude for Financial Advisors forbids that. Analytics platforms constrain what they accept, through concentration limits, minimum holdings and identifier formats, and a household's real positions may not fit. Claude is told never to drop a position, merge holdings, substitute a proxy the advisor didn't name, or adjust a weight to get past a rejection. It reports the failure in the prep doc's Portfolio Review with whatever reason the platform gave, skips the analytics for this prep, and keeps the portfolio data source's own performance and drift data. The platform's limits aren't restated, because the platform enforces and changes them, and a copy can only drift toward being wrong.